The Claude Fable 5.2 and Claude Mythos 5.2 migration guide is a single Claude Platform document that covers upgrading from previous Claude versions to either of those two models. It is the only combined guide among Anthropic's four migration guides. Claude Opus 5.6, Claude Sonnet 5.6 and Claude Haiku 5.5 are handled separately, with one dedicated guide per model.